**Questions and answers for the Claude Enterprise security review**

Before Claude Enterprise launches, the pre-launch checklist calls for a security review with the IT and information security teams. These answers cover data handling and access control.

**Is our data used to train Claude models?**
Not by default. In Claude Enterprise, an organization's data is not used to train Claude models by default.

**How long are conversations kept?**
The organization's own policy governs retention. Documenting those data retention policies is a separate checklist item.

**Can conversations be exported?**
Yes, through the Compliance API.

**What supports security monitoring?**
The Compliance API also provides activity logging for security monitoring, alongside Audit Logs. Access to both should be configured before launch.

**How are permissions controlled?**
Access is role-based. Each member's baseline permissions come from one of four roles: Primary Owner, Owner, Admin or User. On Enterprise plans, custom roles assigned to groups control feature access group by group. Assigning admin roles is also a pre-launch task.

**What else must be done before launch?**
Besides the security review, retention documentation, Compliance API and Audit log access, and admin roles, five items remain. Three relate to identity: reviewing the important considerations before setting up identity management, verifying the domain and then configuring and testing single sign-on (SSO), and configuring user provisioning. The other two are setting up Connectors and completing Claude Code seat configuration.